A published chat artifact is a legacy Claude artifact made public with "Publish" on a Free, Pro, Max, or Ultra plan. Anyone with the link can view and use it without a Claude account, and visitors are asked to sign up only for features that use Claude. People signed in on Free, Pro, Max, or Ultra plans can also copy and save it, and features that use Claude count toward their own usage limits. If you published it before upgrading to Team, the public link keeps working after the upgrade.